**Reading Claude Code's "Not uploading this working tree" message**

Claude Code prints this refusal when a repository upload for a cloud session or branch ultrareview can't follow a git setting. The text names the setting, says where it is set, and gives the fix in its last sentence. Apply that fix. The `core.ignoreCase` version reads:

```text
Not uploading this working tree: core.ignoreCase (which decides whether .gitattributes patterns match file names regardless of letter case) is set in <file>. The upload can’t follow that setting, so a file git changes before storing it (to encrypt it, for example) could be uploaded unchanged. Move the core.ignoreCase line into this repository’s .git/config or directly into your ~/.gitconfig, then retry.
```